**Upgrading our app to a newer Claude model next sprint. What do I read first?**

*It's my first migration, so I don't know how the docs are organized.*

Begin with the Migration Guide page, and treat it as an index:

```
https://platform.claude.com/docs/en/about-claude/models/migration-guide.md
```

Claude Platform publishes a separate migration guide for each target model, meaning the model you are moving to. The page above lists those guides. Reading therefore takes two steps: open the list, then open the guide for your target model. If an agent is doing the research for you, have it make both fetches, since the first one only tells it which guides exist and the second gets the model-specific one.